How full the context becomes before Claude Code compacts is something you can adjust, and the key for that point is `autoCompactWindow`. Whether automatic compaction happens at all is a separate switch named `autoCompactEnabled`. Claude Code reads either key from user, project or local settings, and also from the managed settings that an organization deploys.